**We'd love to pull a whole quarter of spend by project in a single call. What's the longest range allowed?**

The maximum is 31 days. It applies to a Usage and Cost Analytics API request grouped by project, by project tag (a label such as `cost_code` on a claude.ai project), or by both. The same 31 days hold when you add a project or project tag filter, split rows by day with `time_bucket_width` set to `1d`, or send the parameters to the usage endpoint for tokens.

For a quarter, make one request per month, changing both `starting_at` and `ending_at` each time. Shorter time buckets and other dimensions fall under separate limits on grouping by project or project tag. These groupings are in beta, for Claude Enterprise organizations with access to project tags.